**Half our self-hosted workers use the `ant` CLI and half use the Python SDK. Can all of them deliver to `/data/reports`?**

Not if `/data/reports` sits outside the working directory. In Claude Managed Agents (beta), you gather a self-hosted agent's final deliverables by writing one directory's full path into the agent's system prompt, and the worker's file tools need write access to it.

Two kinds of location qualify. A folder inside the working directory is the first, for instance `/workspace/outputs` when the working directory is `/workspace`. A folder anywhere else is the second, and it is available with an SDK worker only: add the directory to `allowed_roots` in Python (`allowedRoots` in TypeScript, `AllowedRoots` in Go). Your Python workers could therefore use `/data/reports`, but the CLI ones couldn't. A path inside the working directory suits both groups.